**What exactly is the Arfiti Estonia plugin? I saw the name and can't tell what it attaches to.**

Arfiti Estonia is a plugin listed in the Claude plugin marketplace on claude.com. Its listing describes it as the Estonia country pack for the Arfiti ERP, so it is the Estonia-specific piece for that ERP (enterprise resource planning) system. The listing names four areas of work. One is the monthly VAT return, another is gross-to-net payroll with the TSD declaration, and a third is the annual report with XBRL for the e-Business Register. The fourth is a guided build of a full year's books.